Two questions can be answered for each tool of a Model Context Protocol (MCP) server connected through the beta MCP connector in the Claude Messages API. Is the tool on? The boolean `enabled` says so, with a default of `true`. Is its description held back from the model at first, for use with the tool search tool that searches large tool sets? That is the boolean `defer_loading`, with a default of `false`. An `mcp_toolset` accepts either one in `default_config` or in a `configs` entry.

```json
{
  "type": "mcp_toolset",
  "mcp_server_name": "google-calendar-mcp",
  "configs": {
    "create_event": {
      "enabled": false
    },
    "list_events": {
      "defer_loading": true
    }
  }
}
```